**Q: I'm writing my own SSE parser for the Claude Messages API. Which events carry a web search?**

A `content_block_start` event opens a `server_tool_use` block named `web_search`. The query follows in `content_block_delta` events of type `input_json_delta`, in the `partial_json` field. After a pause for the search, another `content_block_start` delivers a `web_search_tool_result` block whose `tool_use_id` equals the earlier block's `id`. Claude's cited response comes last.

```sse
event: content_block_start
data: {"type": "content_block_start", "index": 1, "content_block": {"type": "server_tool_use", "id": "srvtoolu_xyz789", "name": "web_search"}}

event: content_block_delta
data: {"type": "content_block_delta", "index": 1, "delta": {"type": "input_json_delta", "partial_json": "{\"query\":\"latest quantum computing breakthroughs 2025\"}"}}

event: content_block_start
data: {"type": "content_block_start", "index": 2, "content_block": {"type": "web_search_tool_result", "tool_use_id": "srvtoolu_xyz789", "content": [{"type": "web_search_result", "title": "Quantum Computing Breakthroughs in 2025", "url": "https://example.com"}]}}
```

Here `srvtoolu_xyz789` is the value that ties the results to the search call that produced them.